**How do I match a scheduled run's start event to its outcome, and get from there to the session?**

Key on `data.id`. In Claude Managed Agents webhooks (beta), `deployment_run.started`, `deployment_run.succeeded` and `deployment_run.failed` carry the same `data.id` for a given run, which is the run ID. `succeeded` means the run created its session, and `failed` means it did not. After a success, fetch the deployment run to read `session_id` (`sessionId` in Java, `sessionID` in PHP, `SessionID` in C# and Go), or subscribe to session events to follow the session's work. After a failure, fetch the deployment run for the error details. Only scheduled runs emit these events; manual runs emit none of them.